While a stress simulation of a custom bicycle frame runs, the rider asks the shop's `claude-opus-5-6` chatbot about paint colors. The app is holding Claude's pause and needs Claude to reply to the rider.

With async tools on the Claude Messages API, the simulation was answered with `status: "running"` and Claude called the `wait` tool. When a user message arrives, stop holding the wait call, answer it, and put the user's text last in the same message, after any late results. If a call stays running, Anthropic recommends ending the answer's `content` with a space and a fixed text:

```json
{
  "type": "tool_result",
  "tool_use_id": "toolu_02",
  "content": "No news. The wait ended after 45 seconds. If a message from the user follows that you have not answered and it needs a tool call, make that call now. Otherwise write your reply in a response with no call, even if you can only say that the work is still running. Do not call wait in that response."
}
```